**Q: How do I remove a plugin from our Claude Enterprise org with an API call instead of clicking through claude.ai?**

Use the Delete Plugin endpoint of the Claude API's Plugins API: `DELETE /v1/organizations/plugins/{plugin_id}`. The call permanently deletes the Plugin together with every version it holds, so earlier versions do not survive it. The result is exactly the same as when an administrator deletes that Plugin in claude.ai.

The endpoint works for Claude Enterprise organizations only, needs an Admin API key with the `write:plugins` scope, and accepts only Plugins in a `manual` marketplace. If you may want an organization-owned Plugin back later, set its organization-wide installation setting to `not_available` instead, and remove or change any group settings, which override it.